**Host values that a Claude Tag domain entry can't use**

When a host isn't accepted for a Claude Tag Bundle's allow or block entry, look at its form. Dotless names like `localhost` are refused, and so are wildcards spanning a whole top-level domain, like `*.com`. The match-everything wildcard has its own restriction: it can't appear in a block entry or beside another host. Allowing all hosts therefore takes an allow entry whose `hosts` list holds only `*`. These rules belong to the Claude Tag API, a beta restricted to Claude Enterprise organizations.